Claude prompt caching's extended 1-hour duration serves prompts whose reuse falls between two bounds: less often than every 5 minutes, yet more often than once an hour. It costs extra and is requested by adding `ttl` to the `cache_control` definition:

```json
"cache_control": {
  "type": "ephemeral",
  "ttl": "1h"
}
```

Two typical fits are an agentic side-agent whose work runs past 5 minutes, and a stored long chat conversation in which the user is generally not expected to reply within the next 5 minutes.